**Q: If I attach a rubric to a Claude Managed Agents session, isn't the agent just marking its own homework in the same conversation?**

The check doesn't happen in the agent's conversation. When a session (one agent run) has a rubric, meaning your list of success criteria, a separate grader evaluates the output against it, and that grader runs in its own context window. Claude then reads the feedback, goes back in, fixes what it missed and resubmits. The cycle repeats until the criteria are met. In a website optimization demo whose rubric required a Lighthouse score above 90, no render-blocking resources and lazy loading for all images, this loop took the Lighthouse score up to 96.